Work done to make agents perform really well today turns into technical debt fast and then drags on the team, in the view of Ramp Staff Software Engineer Austin Ray. His conclusion was that a team covers more distance with its existing resources by targeting a point somewhat ahead, and at times far ahead. In an Office Hours conversation with Boris Cherny about why Ramp builds for models still to come, Ray called this wager a "velocity bet."